The joint confirm in a cost-reduction search for a Claude-powered app is a final pre-registered run of the full (model, prompt, effort) configuration, and it acts as insurance. The winning prompt was selected at an earlier effort point, which may differ from the final one. The direct interaction between prompt and effort is unmeasured, so a prompt tuned under rich thinking may not hold up at lower effort. Testing all three settings together covers that risk.